**All our secrets live in one secret manager. Can the runners and the Agent Proxy share read access to it?**

Not blanket read access. With Claude Code's self-hosted Agent Proxy (public beta), identities that sessions can use must be unable to read the secrets that the proxy, runners, or the orchestrator use. Those identities include the runners' identity, the proxy's cloud identity, and credentials in bundles or the secrets file.

Two reads are permitted. The proxy can read its own secrets, and each runner can read the secret it starts with. Scope access in the secret manager to those two cases, so that a runner's identity can't fetch the proxy's secrets or the orchestrator's.